**`keep` and `clear_at_least` on the `clear_tool_uses_20250919` edit**

`keep` and `clear_at_least` are two options of the Claude API's tool-result clearing edit, `clear_tool_uses_20250919`, which drops old tool results from context. They use different units. `keep` is a count of tool uses, while `clear_at_least` is an amount of input tokens, and the inner `"type"` field states the unit.

```python
{
    "type": "clear_tool_uses_20250919",
    "trigger": {"type": "input_tokens", "value": 200_000},
    "keep": {"type": "tool_uses", "value": 6},
    "clear_at_least": {"type": "input_tokens", "value": 30_000},
}
```

The figures come from a Claude Cookbook Python demo that enabled the betas `context-management-2025-06-27` and `compact-2026-01-12`, and were tuned for visibility rather than production.